**Geo-blocks and IP allowlists versus MCP Registry verification**

Restricting a site by region or by IP allowlist can stop HTTP authentication to the official Model Context Protocol (MCP) Registry, which is currently in preview. The failure happens when the restriction excludes Google Cloud address ranges. Adding one known IP does not solve it, since the verification traffic does not come from a fixed address. It comes from Google Cloud because that is the platform hosting the Registry, which requests `/.well-known/mcp-registry-auth` during `mcp-publisher login http`.